A recruiting-software company serves Claude to employers on Amazon Bedrock, and a staffing agency asks to have retained prompts and responses stored under its own control. The developer has been guessing who qualifies from company size and is about to write a matching script from scratch.

For Enterprise Frontier Safeguards (EFS), the feature the agency is asking about, a platform checks eligibility against Anthropic's eligibility list. The platform gets the ID of the newest list, downloads the list to its own systems, and looks for the end customer in it.

Writing a script first is unnecessary, because the platform's Anthropic account team has one for this lookup. The same team is the contact when the search finds nothing. If the staffing agency isn't on the list, the developer should ask the account team.